**We already run self-hosted environments for Claude Code. I assumed Code Review would execute there too. Is that right?**

No. Code Review, the pull request reviewer for GitHub on Team and Enterprise plans, does its work in a managed environment on Anthropic infrastructure. Self-hosted environments aren't used for these reviews, even when your organization has them. If you want a Claude review to execute on machines that you operate, use a different option: Claude in your own CI with GitHub Actions or GitLab CI/CD, which runs on your own CI runners and requires a Claude API key or cloud provider credentials.